**Claude Code deny list has `Read(~/notes/**)`, then `Read(!~/notes/public/**)`. The `public` folder is still blocked. Why?**

The `!` negation can't touch a rule anchored at your home directory. A deny or ask pattern that begins with `!` exempts paths from earlier rules, but Claude Code always evaluates it relative to the current directory, even if `/`, `~/`, or `//` comes right after the `!`. The prefix doesn't move the anchor.

As a result, `Read(!~/notes/public/**)` removes nothing from `Read(~/notes/**)`. The same limit applies to rules written with `/` (relative to the settings source) and `//` (absolute from the filesystem root). Negations only work against relative rules of the `path` or `./path` form that are listed earlier in the same source.